The audio-guide team at a science museum answers visitor questions with the Messages API. The museum's IT group already runs a monitoring backend that no well-known vendor sells, and the team assumes Claude's request data can't go there.

It can, if the backend accepts the OpenTelemetry Protocol (OTLP). The Claude API and the Anthropic SDK record requests as OpenTelemetry traces, where a trace is the full record of one request through a system. Any platform that accepts OTLP can receive them. Anthropic names 19 partners, such as Datadog and Honeycomb, but that list does not limit the choice.

To trace in code, install the SDK and register a tracer provider; this needs no permission. For API tracing, an Admin adds a destination in the Claude Console or with the Admin API. API tracing works on the Claude API, Claude Platform on AWS and Claude Models on Google Cloud (Anthropic managed).